Backup, collection, or endpoint tooling that finds Claude Desktop on third-party (3P) session working directories by name can go wrong in two ways. Matching any eight-character name can catch parent directories, so limit the search to the directory where the `local_<uuid>.json` session files are. Matching only the eight-character UUID prefix misses directories left by an earlier app version and sessions whose short name was already taken. Those use the name `local_<uuid>/`, so the tooling needs both patterns.